An EFS-eligible workspace can stay on storage that Anthropic runs and still gain two controls: encryption with a customer-managed key (CMEK), and, on Claude Platform, switching off review by Anthropic's human team. Using them doesn't make the workspace Zero Data Retention (ZDR) or put it on Enterprise Frontier Safeguards (EFS, in beta), since the encrypted prompts, responses, and reasoning, called Sealed Safety Data, remain with Anthropic. This set of features goes by the name Enterprise Data Controls.